**How clearing, compaction and memory divided one session**

Tool-result clearing, compaction and the memory tool each activate for their own reason when combined on the Claude API. In the Claude Cookbook demo of March 20, 2026, neither context edit fired until the second batch of file reads pushed context past about 330K tokens. Clearing then dropped the earliest reads, and compaction summarized the remainder into about 2,839 tokens. Memory was active throughout: the agent checked `/memories` first and saved notes for future sessions. The Python settings were tuned for visibility, not production:

```python
betas=["context-management-2025-06-27", "compact-2026-01-12"],
context_management={
    "edits": [
        {
            "type": "clear_tool_uses_20250919",
            "trigger": {"type": "input_tokens", "value": 200_000},
            "keep": {"type": "tool_uses", "value": 6},
            "clear_at_least": {"type": "input_tokens", "value": 30_000},
            "exclude_tools": ["memory"],
        },
        {
            "type": "compact_20260112",
            "trigger": {"type": "input_tokens", "value": 180_000},
        },
    ],
},
```